# Questions and Answers: Extending Claude to Another Legal Practice Group

These answers draw on Anthropic's guide "Claude for the legal industry."

**Does a second practice group have to start from nothing?**
The guide says skills, the reusable workflows that teams build for Claude, compound across teams over time. A skill made for one practice area can be adapted for another on the condition that their work shares structure. Bringing on a second practice group usually goes faster than the first, and the firm's skill library grows.

**What counts as shared structure?**
The guide's example is contract review: a commercial workflow and an employment workflow have most of their structure in common.

**What might an in-house department add next?**
In-house teams, the guide notes, spend most of their time on documents that need to ship fast and are reviewed before going to the business or outside counsel. Its illustrative uses include reviewing and redlining contracts against a playbook, triaging NDAs (non-disclosure agreements) and reviewing counterparty paper, and handling privacy impact assessments and data subject requests. It also names outside counsel billing review and matter management, review of marketing copy and product features, board materials and corporate governance tasks, and regulatory monitoring and compliance updates.

**What about a transactional group at a law firm?**
Anthropic says Claude can compress diligence cycles and improve coverage for these practices. The listed tasks are reviewing M&A diligence documents and writing summary memos, preparing pitch books and competitive analysis, analyzing comparable transactions, drafting CIMs (confidential information memoranda) and offering documents, and tracking closing checklists.